**The `plugin.json` manifest in Claude Code plugins**

`plugin.json` is the manifest of a Claude Code plugin, and it lives in the plugin's `.claude-plugin/` directory. The file has three jobs. It holds the plugin's metadata, such as its name, version and description. It lists the `userConfig` values, which are the settings Claude Code prompts the user to supply. It also declares components, such as commands or hooks, whenever the author defines one inline or stores one somewhere other than its default location.